The removal warning in the Claude Enterprise SCIM sync preview, the summary that the admin console shows before a sync applies, appears when the sync would remove an unusually large share of the organization's members. It helps catch a misconfigured mapping before people who should keep access are removed. An admin who sees the warning should stop and confirm that the change is intentional before continuing.